**Q: In riv2025-long-horizon-coding-agent-demo, did a single workflow deploy both the app preview and the backend stack? And where would I have seen the agent's logs?**

No, two workflows split the deployment. According to the 2026-02-26 status in the CLAUDE.md of this archived Anthropic repository, the deploy-preview workflow built the app and deployed it to CloudFront. A separate deploy-infrastructure workflow built the shared and backend code, ran the CDK tests and deployed the stack. As for logs, output from the agent subprocess was visible in CloudWatch, delivered through Python logging/OTEL. The file listed all three items under "What's Working" for the pipeline on that date.